Mid-conversation system blocks and `usage.output_tokens_details` became available to Go developers on 2026-05-28, shipping with `claude-opus-4-8` in `anthropic-sdk-go` 1.46.0. Six weeks earlier, on 2026-04-16, token budgets and `user_profiles` had come with `claude-opus-4-7` in release 1.37.0. Support for `claude-sonnet-5` was the latest of the three model additions, landing on 2026-06-30 in version 1.54.0 of the Anthropic Go SDK.